**`MAX_MCP_OUTPUT_TOKENS` in Claude Code**

`MAX_MCP_OUTPUT_TOKENS` sets the maximum number of tokens that Claude Code allows in responses from MCP (Model Context Protocol) tools. Its default is 25000. A tool that declares the `anthropic/maxResultSizeChars` annotation is treated differently: its text content follows that character limit instead of the token maximum, while any image content from the same tool remains subject to `MAX_MCP_OUTPUT_TOKENS`.

```bash
export MAX_MCP_OUTPUT_TOKENS=25000
claude
```